**How to sweep Claude effort levels for latency**

Effort controls how many tokens a Claude model spends on a task. To find the level that gives an acceptable wait at acceptable quality on the Claude API, run your eval (a fixed set of tasks with a quality check) at several levels and compare the results.

1. **List the valid levels.** Look at the `thinking` setting your code sends, and keep only the effort levels your model accepts with that setting.
2. **Go in both directions.** Put levels higher than the model's default on the list alongside the lower ones.
3. **Name the level in every run.** Defaults vary across Claude models, so set effort explicitly, in the baseline run too, and you will always know what was measured.
4. **Interleave the runs when timing them.** If you are comparing seconds, do not complete every task at one level and then begin the next level. With three levels A, B and C, alternate among them over the course of the test. Seconds depend on traffic load, time of day and the network, so levels timed in separate blocks may be timed under different conditions.
5. **Check quality beside time.** A lower level trades away some capability, and the eval shows how much your tasks are affected.
6. **Account for the money.** A level above your current one is a paid lever. Work out what it adds per task, and count that amount against the cost limit set for the workload before adopting it.